Most applications that connect to the Claude API will not need any TLS changes for the upcoming certificate update, but some setups should be reviewed. Leaf and intermediate certificate pins have to go, and each client or proxy should be verified as able to handle the new key type. The update affects the certificates served by `api.anthropic.com`, `platform.claude.com`, and `claude.ai`, which are changing to P-384 keys.